**Q: I'm writing my own HTTP wrapper for activating External Storage on the Claude API. Which Anthropic headers should it send, and with what values?**

Two headers are defined for the beta Activate External Storage method. `anthropic-version` is a string and is optional. `anthropic-beta` is an array of `AnthropicBeta` values. The example requests, both for the Claude API and for Claude Platform on AWS, set them this way:

```
anthropic-version: 2026-10-21
anthropic-beta: efs-2026-10-01
```

Authentication headers come on top of these and depend on the platform. The example against `api.anthropic.com` uses `Authorization: Bearer $ANTHROPIC_API_KEY`, while the Claude Platform on AWS example signs the request with AWS SigV4 and adds `x-amz-security-token` and `anthropic-workspace-id`.